**Self-test: grading choices in `/claude-api build-eval`**

These five problems cover the grading step of an eval for a Claude-powered app. The answers follow.

1. A judge model picks the better of two outputs. What does the case's `expected` field contain, and how would that change under other graders?
2. A spam filter's eval set contains both spam and legitimate mail. Which metrics belong in the proposal?
3. A teammate subtracts points from the quality score for slow responses. What is wrong?
4. A summary reads only "33% faster than baseline". What is missing?
5. A rubric proposal lists six criteria and nothing more. What should be added?

**Answers**

1. It contains the baseline response to compare against. Under a programmatic check it would be the literal target, and under a pointwise rubric, where a judge scores one output alone, it might be rubric text specific to that case.
2. Precision, recall and specificity belong there. A set with positives and negatives calls for these confusion-matrix metrics instead of accuracy alone.
3. Response time is a side-channel metric, a figure recorded next to quality, like cost per call or output tokens. The metrics the owner picked are logged on every case under any grader, and each keeps a separate column instead of being folded into the quality score.
4. The absolute number is missing, and it should come first, for example "19.8 s/turn, $0.031/call, 480 output tokens". Production users experience the absolute value, and a bare percentage leaves open whether the latency is 2 s or 20 s.
5. The proposal should also name the criteria that were weighed and left out, with a line on why. That lets the app's owner restore one of them instead of guessing whether it was ever considered.